A bicycle repair shop owner, Darnell, wants customers to get a text from the shop's Zoom Phone line when a bike is ready. His nephew is building the feature and wonders which permission lets an app send a message.

Sending falls under the two write scopes for Zoom Phone SMS. An OAuth scope is a named permission that an app holds, and Zoom's classic ones are listed in `classic-scopes.md`, part of the Zoom plugin in Anthropic's `knowledge-work-plugins` repository. There, `phone_sms:write` is described as "View and manage your Zoom Phone SMS information", while `phone_sms:write:admin` covers the same for all users. Each has a single associated API: Post SMS message.

For Darnell's own SMS the nephew picks `phone_sms:write`, and for all users he picks `phone_sms:write:admin`. Calls that read messages, such as Get SMS by message ID, are not listed under either write scope.